Exactly one of three parameters tells `auth.claude.com` what to revoke in the Claude Platform OAuth beta. You can pass `token`. You can pass `connection_id`, the `ocon_` ID of a link to your app. Or you can pass `user_profile_id`, which points to your organization's record of a customer. Omitting all three or combining them is refused as `invalid_request`. These requests go to the revocation endpoint, `/v1/oauth/revoke`, and the standard that applies there is token revocation, RFC 7009.